Kwame administers desktops for an engineering consultancy that reaches Claude through Azure AI Foundry. Setting up the desktop app, he starts assembling an endpoint address by hand and wonders which field it belongs in.

For a direct connection he doesn't have to supply the address. Claude Desktop on 3P, configured through managed keys, has `inferenceFoundryResource`, shown as "Azure AI Foundry resource name". It is a string, available since version 1.2581.0, and it holds the resource name that is used to construct the endpoint URL, whose default form is `https://RESOURCE.services.ai.azure.com/anthropic`. Kwame enters only his resource's name as the value. He can put it in an MDM profile or the local configuration file with no user approval, or return it from a bootstrap server, where the key's Consent required label means the user may have to approve it first.